**Commit message: switch the floor-plan reader from a hosted image to a file on disk**

*Project: Claude API client, TypeScript SDK, model `claude-opus-5-6`.*

The prototype pointed Claude at a sample that was hosted online. A hosted image needs only its address, with no file access and no encoding step, so the image block was this short:

```typescript
{
  type: "image",
  source: { type: "url", url: "https://example.com/image.png" },
}
```

The command-line tool now receives PNG files that were never uploaded anywhere and have no address to give. Claude vision offers two ways to supply an image, chosen through `source.type`: `"url"` for a reference by address and `"base64"` for data embedded in the request. This commit moves to the second.

Changes:

1. Import `fs`, read the file and encode it as base64.
2. Set `source.type` to `"base64"`.
3. Remove `source.url` and put the encoded string in `source.data`.
4. State the format in `source.media_type`, which is `"image/png"` for these files.

Resulting code:

```typescript
import Anthropic from "@anthropic-ai/sdk";
import fs from "fs";

const client = new Anthropic();
const imageData = fs.readFileSync("image.png").toString("base64");

const response = await client.messages.create({
  model: "claude-opus-5-6",
  max_tokens: 16000,
  messages: [
    {
      role: "user",
      content: [
        {
          type: "image",
          source: { type: "base64", media_type: "image/png", data: imageData },
        },
        { type: "text", text: "What's in this image?" },
      ],
    },
  ],
});
```

Unchanged: the outer `type: "image"`, the user role and the `client.messages.create` call. The web front end, which works with published pictures, stays on the `"url"` form.